**I'm new to Claude Code plugins. I put everything in `.claude-plugin/`, the plugin shows under Installed with no errors, but typing `/` doesn't list my skills. What did I miss?**

The folders are one level too deep. `.claude-plugin/` should hold only `plugin.json`, and Claude Code never scans a `skills/` directory placed inside it. Skills are read from `skills/` and commands from `commands/`, both at the plugin root:

```text
my-plugin/
  .claude-plugin/
    plugin.json
  skills/
  commands/
```

Move those directories up to the root, then run `/reload-plugins` in your session. To confirm the fix, open the plugin's details pane in `/plugin`, which should now list the skills, and type `/` to see them offered.